**Code review flagged that our Claude Enterprise MCP tunnel values still set `certificates.setupTokenSecret`, though that Secret is gone. Will the next upgrade break?**

No, and the value should stay as it is. With the **Setup token** certificate option, you delete the `tunnel-setup` Secret because a running install doesn't need the token. The tunnel stack's later upgrades and syncs work without that Secret, so leave the install's `certificates.setupTokenSecret` value in place even though it names something you removed.

A better point for the reviewer to check is revocation. Deleting the Secret doesn't revoke the token, so confirm that an Owner also revoked it under **Setup tokens** on the tunnel's page in claude.ai.